**I'm getting permission denied errors from the end-to-end tests in the Claude Agent SDK for Python. That means my API key is bad, doesn't it?**

The `e2e-tests/` README points at the tool configuration for this error instead. It advises two checks. Verify that the `allowed_tools` parameter includes the necessary MCP (Model Context Protocol) tools, and check that the tool names match the expected format, for example `mcp__calc__add`. Key problems appear under other symptoms in the README's troubleshooting list: an unset key gives "ANTHROPIC_API_KEY environment variable is required", and key validity and quota are what it says to check when tests time out.